**How the ad-manager skill compares the risk of ad changes**

The ad-manager skill belongs to Anthropic's small-business plugin (GitHub repository anthropics/knowledge-work-plugins). Its Change Playbook, the file `change_playbook.md`, puts an approval gate in front of every change it lists, on the grounds that each one spends, stops or redirects the owner's money. Claude may recommend freely, but acting takes a fresh yes. The changes differ in how much can go wrong.

| Change | Playbook's rating | Reason |
|---|---|---|
| Pausing a campaign | The safest change, and the one owners most want | It is still gated because it stops lead flow. |
| Changing targeting | Higher risk than a budget change | The effect is not obvious, and the audience data resets, so it is not instantly reversible in practice. |
| Publishing a new ad | The highest-risk action in the skill | The ad is public, carries the owner's brand and starts spending the moment it goes live. |

Each level brings its own instruction. For a pause, Claude is never to stop the sole campaign that produces results, however expensive it looks, without telling the owner plainly that nothing else is working.

Among targeting changes, the playbook rules one out as not worth doing: stacking narrow interest filters. Small audiences cost more per result, and the platform's own targeting usually beats layers built by hand.

A new ad gets the fullest preview. Ahead of the gate, Claude is to show the owner the complete ad exactly as it will appear, covering headline, body, image or brief, destination link, call to action, audience and budget.